A hospice nurse has been collecting memories from her aging mother and wonders whether a genealogy tool for Claude handles only distant ancestors, or also parents, living relatives and the basic question of how to begin a tree. The AncestralFire plugin in the Claude marketplace includes a component named ancestralfire, and its description answers her. It covers anything about the person's own family, family history or genealogy, naming ancestors, grandparents, parents and relatives. It also covers the family tree itself and how to start or grow one. Her questions about her mother and her wish to start a tree both fall within that description. The plugin also includes a connector, Ancestralfire, which connects to `mcp.ancestral-fire.com`.